Customers of a meal-kit delivery company sometimes complain that the substitution assistant takes a long time to answer. The assistant runs as Claude Managed Agents sessions, with a few plain Messages API calls beside them, and the developer cannot tell which model calls or tool calls happened in a slow conversation. Editing every call site to add timers is not appealing.

OpenTelemetry export from the Claude API covers this. Once it is set up, the API can emit a span (one recorded unit of work in a trace) for each model request and for each tool use that the API runs, across Messages API requests and Managed Agents sessions. The spans show up in the team's observability platform, and the application code stays as it is. Setup means adding a destination in the Claude Console that holds the platform's OTLP endpoint and credentials.